**New to system prompts: what do I write so independent lookups happen together?**

I have a few tools hooked up to a Claude 4 model through the Claude API, and I'd like Claude to request them in the same turn when they don't depend on each other. I'd rather copy tested wording than make up my own.

**Answer:** For Claude 4 and later models, add this sentence to the system prompt:

```text
For maximum efficiency, whenever you need to perform multiple independent operations, invoke all relevant tools simultaneously rather than sequentially.
```

It raises the likelihood of parallel tool calls, meaning several tool calls in a single response. If the default isn't sufficient, a longer and stronger instruction wrapped in `<use_parallel_tool_calls>` tags is recommended. That version adds examples and tells Claude to "Prioritize calling tools in parallel whenever possible."